**I'm writing a parser for the legacy Messages usage report. Does a successful call give me a plain list, or is it wrapped in something?**

It is wrapped. A 200 response from Get Messages Usage Report (`GET /v1/organizations/usage_report/messages` on the Claude API) is a JSON object with three top-level fields:

- `data` is an array of time buckets, oldest first, with one bucket per `bucket_width` interval and at most `limit` buckets per page.
- `has_more` is a boolean that says whether more results exist.
- `next_page` is an opaque cursor string for the following page, or `null` when `has_more` is false.

Your parser should therefore read usage from `data` and allow `next_page` to be null. The endpoint is part of the legacy Usage and Cost API, and new integrations should use `GET /v1/organizations/analytics/usage` in the Usage and Cost Analytics API.